**Q: My dashboard counts every federated authentication with outcome "success" as credentials issued. Is that accurate?**

It does not hold for OAuth apps. On a `platform_federated_authentication` activity in the Claude Compliance API feed (`GET /v1/compliance/activities`), `status.outcome` says whether the token exchange succeeded or was denied. When the attempt came from an OAuth app, "success" means that the app authenticated. It does not mean that credentials were issued.

This activity type covers both federated workload identities exchanging an OIDC token for Anthropic API credentials and OAuth apps authenticating with a token from their identity provider. To separate them in the dashboard, check `event_data.oauth_app_id`, which names the requested OAuth app and is absent for other callers.